An engineering manager is paged because her team's Zoom feature returns `Invalid access token`. The developer who built it is on leave, and nobody on call remembers how the app was registered or what credential it sends.

The first triage step in the Zoom plugin's Token and Scope Troubleshooting guide answers exactly that gap. The Zoom plugin is a partner-built Claude plugin in Anthropic's knowledge-work-plugins repository. Step one asks two questions.

Which app type is it? The choices are Server-to-Server (S2S) OAuth, General App (User OAuth), Chatbot, Meeting SDK or Video SDK.

Which token is being sent? The choices are a user OAuth access token, an S2S OAuth access token, a bot token or an SDK JWT.

The manager has the on-call engineer write down both answers before touching anything else, since later steps check the endpoint and its scopes against the app type and token.